A newly created MCP (Model Context Protocol) task, which tracks the execution state of the request it wraps, has exactly one permitted starting status. SEP-1686, written 2025-10-20 and preserved as history of the `2025-11-25` specification's experimental tasks feature, names it `submitted`. Six next statuses are allowed: `working`, `input_required`, `completed`, `failed`, `cancelled` and `unknown`. Work that finishes at once does not have to pass through `working`, because the client or server executing it is permitted to jump directly from `submitted` to `completed`.